**Q: I keep firing off half-written prompts in the Claude Code VS Code extension because Enter sends immediately. Can I change the send key?**

You can. Enable `claudeCode.useCtrlEnterToSend`, and prompts are sent with Ctrl/Cmd+Enter instead of Enter. The setting's default is `false`, which is why a plain Enter currently submits your message.

To change it, open VS Code's settings with `Cmd+,` on Mac or `Ctrl+,` on Windows and Linux, search for `claudeCode.useCtrlEnterToSend`, and turn it on. Turning it off again returns the extension to sending with Enter.